`agents.create()` marks only `name` and `model` as required when defining an agent in Claude Managed Agents. `name` is a human-readable string of 1 to 256 characters. `model` is either a bare Claude model ID or an object taking `id`, `speed`, `effort` and `inference_geo`. This TypeScript SDK call supplies both fields, with the bare string form for the model:

```ts
const agent = await client.beta.agents.create({
  name: "Coding Assistant",
  model: "claude-opus-5-6",
});
```